**Why an Owner reviews the tunnel ID and domain before setup**

Before going further with a Claude Enterprise MCP tunnel install, the engineer should have someone with the Owner role open the tunnel's page in claude.ai and read its ID and domain against the deployment's copy. That copy sits in `.env` for Docker Compose and in `values.yaml` for Helm. A person has to do the comparison because an incorrect domain goes unnoticed by the part of the tunnel stack known as the setup component.